Whenever a new model is announced, a pharmacologist reads its published scores and still cannot tell whether it would handle his own tasks any better. AI Fluency for Scientists, a beta course on Claude Academy, makes the same observation: new models come out often, and their public scores say little about a scientist's own work. Its part titled "Set benchmarks for the progress that matters to you" gives him a repeatable way to measure whether AI is getting better at the tasks he cares about, and to decide in advance what he will do when it is. He builds a personal five-task benchmark, so when a new model comes out he can tell in minutes whether it is better at his work.